**New to tool use here. Claude sometimes picks the wrong tool in my Claude API app, and I'm tempted to add a paragraph to the system prompt explaining which tools exist. Good idea?**

Fix the tool definitions instead. Claude already receives your tool schemas as part of the request, so a recap in the system prompt adds tokens and repeats what is there. When the wrong tool gets called, work on two things. First, sharpen the tool names so that each one says plainly what the tool does. Second, rewrite the descriptions so that they don't overlap and no two tools appear to cover the same job. These edits typically resolve the confusion without costing any extra tokens.